Lists of people, roles, and teams already fill three tabs of a chemical distributor's IT overview for Claude Enterprise. The fourth tab, "What is switched on here?", is empty, because nothing in those lists says how each organization is configured.

That answer comes from a different part of the Compliance API: the effective-settings endpoint. For one organization at a time, it returns the data-privacy, security, and capability settings actually in force. It complements the directory endpoints, which cover organizations, users, roles, and groups.

To fill the tab, the developer lists organizations with `GET /v1/compliance/organizations` and requests effective settings for each `uuid`, using a Compliance Access Key with the `read:compliance_org_data` scope. In the settings response, `organization_id` is that same bare UUID, without the `org_` prefix, so rows line up with the organization list directly.